**`anthropics/claude-code-action@v1` with an `x-api-key` gateway**

`anthropics/claude-code-action@v1` runs Claude Code in GitHub Actions. For an LLM gateway (an organization's proxy to the model provider) that expects its key in the `x-api-key` header, the step sets two variables in its `env` block: `ANTHROPIC_BASE_URL` for the gateway address and `ANTHROPIC_API_KEY` for the gateway key.

```yaml
steps:
  - uses: anthropics/claude-code-action@v1
    env:
      ANTHROPIC_BASE_URL: https://llm-gateway.example.com
      ANTHROPIC_API_KEY: ${{ secrets.GATEWAY_API_KEY }}
```

Leave out the `anthropic_api_key` input, because it overrides `ANTHROPIC_API_KEY`. A bearer-token gateway additionally needs `ANTHROPIC_AUTH_TOKEN`.